**Q: My MCP client hit an error partway through a server's sampling request. Do I have to send the original call again with the error attached?**

No. Under Model Context Protocol version `2026-07-28`, a client that runs into an error while handling a sampling request does not need to replay the initial call with an error message. Sampling is the feature through which a server asks the client to get an LLM completion on its behalf, and with the `InputRequiredResult` pattern the server is not waiting for a response. That leaves no pending wait for an error reply to release.

Sampling itself is deprecated as of `2026-07-28`. New implementations SHOULD NOT adopt it, and existing ones SHOULD migrate to integrating directly with LLM provider APIs.